**Worked example: reading a request timeline against the cache clock**

A coding agent on Claude Sonnet 5.5 sends a long shared prefix to the Claude API on every turn. It uses prompt caching with the default marker, whose entry has a 5-minute TTL (time to live):

```json
"cache_control": {"type": "ephemeral"}
```

Here are four of its requests.

| Request | Starts at | Generates for | Cache result |
|---|---|---|---|
| A | 10:00 | 1 minute | Writes the entry |
| B | 10:02 | 1 minute | Reads it, timer resets |
| C | 10:04 | 4 minutes | Reads it, timer resets |
| D | 10:10 | 1 minute | Miss |

Requests B and C hit because each began less than 5 minutes after the previous start. Each read also restarted the entry's timer with no extra charge for the refresh, which holds for the 1-hour TTL as well.

Request D began only 2 minutes after C finished, yet it missed. The clock runs from the moment a request starts, so C's entry was good until 10:09. Four minutes of generation left roughly one minute for the next request to begin.

If every turn looked like A, B and C, the 5-minute TTL would stay warm indefinitely and be strictly cheaper, because the 1-hour TTL would add only its doubled write price. The 6-minute gap from C to D falls in the 5-60 minute range, the one window where the 2× write pays off:

```json
"cache_control": {"type": "ephemeral", "ttl": "1h"}
```

That conclusion is specific to the model. On Claude Fable 5.2, Claude Fable 5.1 and their Mythos counterparts, staying on the 5-minute TTL and sending a keep-alive request while idle is usually cheaper even in that window.